**Worked example: which key holds each item in Claude Enterprise?**

Priya belongs to a Claude Enterprise organization with a customer-managed encryption key (CMEK), a key that the organization provides. Her admin sorts her data by key.

1. *A project file written before the key took effect.* Anthropic's key. Its search index content stays there too until the content is updated or deleted. If the organization revokes its own key, that indexed content isn't locked.

2. *A Claude Slides deck made in a chat after the key took effect.* The organization's key. The answer is the same for Claude Docs, Data, Motion, Sheets, Whiteboards, Design and beta design systems, in conversations or the **Artifacts** tab. Her work from the retired standalone app at claude.ai/design might not be under the organization's key.

3. *Her profile picture, name, email address and device names.* Anthropic's key, as account data.

4. *Her **Instructions for Claude** in Personal preferences and her Cowork **Global instructions**.* Anthropic's key. They live at the account level and follow her across every organization she belongs to.

5. *An **Always allow** approval for a connector's skill.* Anthropic's key, saved with the connector ID and the skill's name and version. This arises only when skills from connectors are on. The connector's cached skill list, with frontmatter and file paths, sizes and hashes, sits under the same key.

6. *A term she typed into a search.* Some searches put the typed terms in the request URL, so they might be logged outside the organization's key.

Separately, Anthropic can preserve specific records under its own key in three narrow cases.